A site reliability engineer suspects that one discount deal her predecessor bought is going mostly unused. She needs to look at that single purchase, see how much of it gets used each day, and learn which machines benefit from it.

The Archera connector in the Claude marketplace lets a user inspect individual cloud commitments on AWS, Azure and Google Cloud. Cloud commitments here means Reserved Instances, Savings Plans and Committed Use Discounts. According to Archera's listing, the connector shows which commitments are active, which are expiring and which are underutilized. It also gives each commitment's daily utilization and the resources each one covers.

After selecting "Add to Claude" on the Archera page, she can ask Claude in plain language which commitments are underutilized, then ask for the daily utilization and covered resources of the one she suspects.